**Q: Now that my code gets back a whole message object from Claude, how do I pull out just the readable part to show people? Python.**

Filter the message's `content` for blocks whose `type` is `"text"` and join them:

```python
def text_from_message(message):
    return "\n".join(
        [block.text for block in message.content if block.type == "text"]
    )
```

In conversations with tools, a message from Claude can hold several blocks, with text blocks sitting next to tool use blocks (Claude's requests to run a function). `text_from_message` collects every text block, skips the other types, and returns one string with newlines between the pieces. It is useful when you display Claude's final response to users, after Claude has stopped requesting tools.